**I'm worried that one of my GoHighLevel workflows keeps texting people after they reply, or sends things twice. Can the Workflow Builder for GoHighLevel plugin catch that?**

Both problems are named in the description of audit-automation, one of the skills in the Workflow Builder for GoHighLevel plugin from the Claude marketplace. According to the plugin's listing, the skill checks a GoHighLevel workflow for mistakes such as no stop after a reply, double messages, texts at night, missing consent, gaps and dead ends. It also gives the fix for each mistake that it finds. Editing the workflow belongs to a different skill in the same plugin, change-automation, which shows the old and new version before saving.